**Field reference: `study-plan.yaml` in the claude-for-legal Law Student plugin**

The `/law-student:study-plan` skill in Anthropic's claude-for-legal repository saves its plan as a data file at `~/.claude/plugins/config/claude-for-legal/law-student/study-plan.yaml`. The template opens with single-value fields, shown here with their sample values:

```yaml
plan_type: bar  # or law-school-exam or semester
exam_date: 2026-07-28
jurisdiction: CA
exam_format: state-specific  # or NextGen / UBE
created: 2026-05-08
last_updated: 2026-05-08
weeks_to_exam: 12
hours_per_week: 25
days_per_week: 6
mode: normal  # or cram
```

Four structured fields follow: `phases`, `subjects`, `schedule` and `session_history`.

- **`phases`**: every phase carries a `name`, a `start`, an `end` and a `focus`.
- **`subjects`**: every subject carries a `priority`, its `weekly_hours` and a list of `methods`.
- **`schedule`**: every date lists its sessions, each with `subject`, `method` and `duration_min`. MBE sessions add `n_questions`.
- **`session_history`**: an empty list at first. The bar-prep, flashcards, drill and irac skills append to it as sessions complete.

The template's sample subject entry for a weak subject reads:

```yaml
subjects:
  evidence:
    priority: high  # weak
    weekly_hours: 5
    methods: [mbe, flashcards, essay]
```

One further key is recorded for students enrolled in a commercial prep course: `prep_course_mode: supplement | replace`. Its value comes from one question that the skill has Claude ask and wait on, and the student must pick a single option, meaning the plan either layers on top of the course or takes its place. The skill rules out choosing both because two full curricula run against each other burn students out.